**For a long time my code has shortened old tool results before resending the conversation. Can I keep doing that on Claude Opus 5.5?**

No. That kind of application-side pruning shouldn't be used on models with preserved thinking, a group that includes Claude Haiku 5.5, Claude Sonnet 5.5, Claude Opus 5.5 and Claude Fable 5.2.

On these models, when your application edits an earlier turn such as a tool result, the thinking blocks already sitting after it become invalid. The request can then come back with a 400 error.

Replace your pruning function with server-side compaction. The Claude API doesn't treat it as rewriting a tool result, and the same is true of server-side context editing, which clears stale tool results.